Data can still leave a host-restricted Claude Managed Agents sandbox through DNS: code may ask cluster DNS for any name, and the operator of that domain's name server receives it. The allowlist also ignores content, keeps no excluded internal ranges, and believes each listed host's DNS about its location, so only hosts with trusted DNS belong on it. Matching goes by hostname, which leaves out IPs the sandbox never resolved and addresses that a permitted name pointed to earlier. These limits apply to `egress.mode: fqdnGke` in the `cma-sandboxes` Helm chart, available on GKE with Dataplane V2.